Entries in `inputRequests`, the field where an asynchronous MCP task lists its outstanding server-to-client requests, get no special handling under SEP-2663, the Tasks Extension proposal created 2026-04-27. Clients MUST treat each entry as they would the equivalent standalone request from the server. An elicitation request surfaced through `inputRequests`, for example, is subject to the same trust model and the same user-facing behavior as a direct `elicitation/create` request. SEP-2663 is a Final proposal preserved for the record, and the current Model Context Protocol specification holds the authoritative text.